**The Claude Enterprise organization**

Among Claude's two organization types, Claude Enterprise is the one for people who work in Claude apps such as claude.ai. Its counterpart, the Claude Console organization, serves teams that build with the Claude API. The contents of an Enterprise organization reflect its purpose: members, and alongside them chats, projects, and files.

**Setup and management.** One location covers both jobs. An administrator begins setting up the organization in Organization settings at claude.ai/admin-settings and returns there to manage it.

**Roles.** Every member holds exactly one organization role. Primary owner, organization owner, and user are examples of these roles. A member list for the organization thus needs only one organization-role entry per person.

**Observing use.** To learn how people use Claude, an administrator opens the Analytics dashboard, found in claude.ai at claude.ai/analytics.

**Management from code.** A program manages the organization with an Enterprise Admin API key. The key's scopes define its reach: it works through the APIs that those scopes cover. For audits, the Compliance API is the interface that reads records.

**An example week.** On Monday, an organization owner reviews the organization's setup at claude.ai/admin-settings. On Wednesday, a department head asks how staff have been using Claude, and the owner answers from the Analytics dashboard. On Friday, an engineer wants to automate a management task, so the two of them identify the API involved and confirm that the Enterprise Admin API key's scopes cover it.

**Check your understanding.** Which address shows how people use Claude? claude.ai/analytics. What determines the APIs an Enterprise Admin API key works through? Its scopes.